A new hire on a language-tutoring app clones the repository, starts the server and finds that the first call to Claude fails. The app uses Claude Models on Google Cloud (Anthropic managed), Anthropic's Claude API reached through a Google Cloud project. She wants to test her Google login separately from the app's code.

The SDK client for this offering gets its access token from Application Default Credentials (ADC), the Google mechanism that locates credentials in the environment. One command checks whether ADC is working:

```bash
gcloud auth application-default print-access-token
```

A printed token shows that ADC can supply one. If she has not yet set up credentials for local development, she runs `gcloud auth application-default login` and repeats the check. Permissions are a separate matter: a caller without the IAM permission that a request needs gets an HTTP 403 error from Google Cloud.